On Tuesday morning a sync job at an asset management firm behaves strangely: it lists every Cowork and Claude Code session from staff machines, but each attempt to fetch the conversation fails with a 503. The firm runs Claude Enterprise with its own encryption key, which an administrator made unusable during maintenance.

This matches how the Compliance API treats customer-managed encryption keys. Organizations that use such keys receive local session transcripts (sessions run on users' machines) as usual. While the key cannot be used, the messages endpoint returns 503 Service Unavailable instead of transcript content, and session metadata is still listed.

The job should therefore treat listing and fetching as separate outcomes. It can keep recording metadata such as `user.id`, `product_surface`, `created_at`, and `updated_at`, mark the sessions whose messages returned 503 as pending, and fetch those transcripts again once the key is usable. A 503 here should not be stored as an empty session.